A technology journalist is writing about Anthropic's feature for keeping Claude's replies in a fixed format. She wants to know which customer Anthropic featured at launch and how to describe that company accurately in a line or two.

The company is OpenRouter, the customer spotlighted in Anthropic's November 14, 2025 announcement of structured outputs on the Claude Developer Platform. Structured outputs is the feature that Anthropic says makes API responses match a developer's JSON schemas or tool definitions. According to that announcement, OpenRouter provides more than 4 million developers (written as "4M+") with access to all major AI models through a single, unified interface. Since the figure comes from that announcement, she should attribute it to Anthropic's post and give its date. The spotlight also quotes Chris Clark, OpenRouter's COO, on the feature's value for agent workflows.